**What Claude does not know about the user**

Claude, the AI model from Anthropic, doesn't have any context about three things: the user, the user's task, and the user's organization. In this respect it resembles a newly-hired contractor. The consequence for prompt design, the craft of writing instructions for Claude, is practical. A request such as "write the update for my team" leaves Claude without knowing who the team is, what the update covers, or where the user works, unless the user states those details.